**The `tag_value_not_on_list` error**

`tag_value_not_on_list` is an HTTP 400 error code from Update Project Tags in Claude's Admin API (beta, for eligible Claude Enterprise organizations). It applies to a tag key that accepts only its active listed values or the value the project already has, and it means the value sent was neither. Add the value to the list first. If the value is archived, it must be made active again in claude.ai's settings.